**Deciding whether to keep the directory as a plugin source**

An Owner weighing whether a Claude Team or Enterprise organization should keep the directory as a plugin source can factor in what Anthropic checks for the plugins listed there. Each version of a listed plugin gets a security scan, and listed plugins go through automated validation. These checks are part of Anthropic's directory review.